Knowing what one wants to accomplish makes it simpler to decide what to type when Claude, Anthropic's AI assistant, opens with an empty box. Working well with Claude is also something people can learn and get better at, whether or not they have used AI before. Both ideas come from Claude 101, a course offered on Claude Academy.